A contract data analyst works on his own laptop for a client that runs a Claude apps gateway, the service its Claude Code requests go through. Nobody has put managed settings on the laptop. He wants sign-in to open on the client's gateway every time.

Since Claude Code 2.1.295, he can arrange this himself. That release added support for two keys in a user's own settings: `forceLoginMethod: "gateway"` and `forceLoginGatewayUrl`. He sets the first as written and uses the second for the gateway's URL. After that, the `/login` command opens on that Claude apps gateway.

The support for placing these keys in user settings applies on machines with no managed settings, which describes his laptop.